# Worked example: reading effective settings for a Claude Tag channel

Suppose a team uses the Anthropic Terraform provider (`anthropics/anthropic`) to inspect one Claude Tag channel in Slack. The `anthropic_beta_claude_tag_slack_channels` data source lists a workspace's channels in a read-only `items` list, where every entry has `id`, `created_at`, `updated_at`, `settings`, `slack` and `sources`.

```hcl
data "anthropic_beta_claude_tag_slack_channels" "one" {
  slack_workspace_id = "T0123ABCD"
  slack_channel_id   = "C0456EFGH"
  include_inherited  = true
}

output "channel" {
  value = data.anthropic_beta_claude_tag_slack_channels.one.items
}
```

Assume two settings levels, the channel and a broader level above it, are filled in as follows.

| Setting | Broader level | Channel |
|---|---|---|
| `environment_id` | a value starting with `env_` | a value starting with `ccpool_` |
| `instructions` | text A | text B |
| `model` | not set | not set |

Because `include_inherited` is `true`, `settings` shows what applies in the channel.

For `environment_id`, the nearest level that sets it decides, so the channel's value is returned. The `ccpool_` prefix marks it as a self-hosted runner pool, whereas `env_` marks an environment that Claude's sessions run in.

For `instructions`, neither text replaces the other. Instructions from every contributing level are joined, broadest first, so text A comes before text B. The list in `sources.instructions` names those levels in the same order.

For `model`, which would hold a model identifier or the name of a model line, no level sets a value. Claude therefore uses the product's default model.

With `include_inherited` omitted, `settings` would hold only what the channel itself stores, so text A would be absent.